**Q: My PHP code treats the beta `stop_details` as always describing a refusal and reads the refusal fields straight off it. That's still safe, right?**

Not from version 1.25.0 of the Anthropic PHP SDK onward. That release, dated 2026-12-22, made `stop_details` in the beta types a union, meaning that the value can be one of several types. The release also added `schema_enforcement_failed` to the beta `stop_details` types.

Change your code to check the type of `stop_details` first, and read a refusal's fields only once you have confirmed that the value is a refusal. The union change was reported for the beta types, and it arrived together with support for resumption and server timeouts.